**Users can narrow the date range while scrolling our Claude Managed Agents session list, and sometimes the next page returns a 400. What's going on?**

The narrowed range probably leaves out the spot your cursor points to. With `GET /v1/sessions` in Claude Managed Agents (beta), changing a `created_at` filter so that it excludes the cursor's position returns a 400 error. One other change between paginated requests does the same: sending a `page` cursor with an `order` different from the one the cursor encodes. The other query parameters, including `limit` and the remaining filters, may change from request to request. When a user edits the dates or flips the sort, discard the stored cursor and request the list again without `page`.